The incident.io plugin, listed in the Claude plugin marketplace on claude.com, is described there as making an agent fluent in incident.io. Its scope falls into three areas. The first is responding to incidents and investigating them. The second is working with on-call schedules and escalations. The third is authoring operational content, meaning the runbooks, skills, plugins and architecture docs that incident.io investigations draw on.